**Questions and answers: data handling for Claude's thinking feature**

*What is thinking, and which models have it?*
Thinking gives Claude room to reason through a problem before the answer begins. No Claude model lacks it.

*Can thinking be used under zero data retention?*
Thinking is eligible for zero data retention, abbreviated ZDR. The eligibility carries a condition: restrictions apply to Covered Models.

*Is thinking HIPAA eligible?*
It is, with one exception. Thinking titles, the short status lines shown while Claude thinks, fall outside HIPAA eligibility.

*What happens if a HIPAA-enabled organization asks for titles anyway?*
The request fails. Sending the beta header `thinking-display-titles-2026-12-01` from such an organization produces a 400 error.

*To which endpoint do these eligibility statements apply?*
They apply to `/v1/messages`, the Messages API endpoint, when it is used with the `thinking` field. This Python SDK call to Claude Opus 5.6 has that shape and sends no titles header:

```python
import anthropic

client = anthropic.Anthropic()

response = client.messages.create(
    model="claude-opus-5-6",
    max_tokens=16000,
    thinking={"type": "adaptive", "display": "summarized"},
    messages=[{"role": "user", "content": "Compare two sorting strategies."}],
)
```

*What does `"display": "summarized"` do in that call?*
It fills each thinking block in the response with a readable summary of the reasoning. The cost is identical with or without the summary.